Running the agent server on their own machines appeals to the team behind a hardware store's project-planner assistant, since they already operate a cluster. A newly hired developer goes looking for a way in and sees only a notice about access.

What they want is self-hosted Claude Managed Agents, where the team runs the server itself, on Docker Compose or Kubernetes. Access is by request, and there are two cases.

If the company doesn't have it yet, the step is to contact its Anthropic account team and ask.

If the developer belongs to a Claude Console organization that already has access, the steps are to sign in to the Claude Console at https://platform.claude.com, switch to that organization, and then reload the page. The new hire should ask teammates which organization has access, if any, before writing to the account team.